# How to Run a First Review with the Code Review Plugin

This guide covers Anthropic's Code Review Plugin, which reviews pull requests (PRs) through the `/code-review` command.

**1. Confirm that the command is available.** According to the plugin's README, it is included in the Claude Code repository, and the command is automatically available when using Claude Code.

**2. Check the requirements.** The project must be a Git repository with GitHub integration. The GitHub CLI, `gh`, must be both installed and authenticated. CLAUDE.md files, which record a repository's guidelines, are optional, but they are recommended for guideline checking.

**3. Create the PR and review it locally.** The command has this form, with one optional flag:

```bash
/code-review [--comment]
```

From the PR branch, run it without the flag. The review then goes to the terminal only, which is the default:

```bash
/code-review
```

**4. Read the feedback and make any necessary fixes.**

**5. Post the review if it should appear on the PR.** This step is optional. The `--comment` flag publishes the review as a comment on the pull request:

```bash
/code-review --comment
```

**6. Merge when the PR is ready.**

The same command also fits a CI/CD pipeline. There it is triggered when a PR is created or updated, it runs as `/code-review --comment` so that review comments are posted, and it skips the PR if a review already exists.